Suppose an application runs as the service account `my-app@my-project-id.iam.gserviceaccount.com` and has to call Claude Models on Google Cloud (Anthropic managed). The account gets that ability from a project-level grant of the Claude User role, `roles/claude.user`. With the gcloud CLI, the grant is made as follows, with your own project ID and service account substituted:

```bash
gcloud projects add-iam-policy-binding my-project-id \
  --member="serviceAccount:my-app@my-project-id.iam.gserviceaccount.com" \
  --role="roles/claude.user"
```